**`stop_details.resumption.token`**

`stop_details.resumption.token` is the path to the resumption token, the value that lets a later request continue a paused turn in Resumable Messages (Claude API, beta). Beside it sits `stop_details.resumption.type`. As long as that type is `"available"`, the client sends the token back and the turn goes on. Each resuming request uses the token of the response that just paused.

```json
"stop_details": {
  "type": "max_tokens",
  "resumption": { "type": "available", "token": "Er0BCkYIBxgC..." }
}
```